`Q6L2SF6YDW` was the Apple Team ID to use when allow-listing the Claude Science desktop app (now closed) on a Mac. A rule on that Team ID covered Claude Science in a browser tab and Claude Science in its own window, which macOS treated as different apps. The same rule also covered the app's helper programs, signed with identifiers such as `com.anthropic.claudescience.helper`.